Before each board meeting, Samira, a finance manager, produces three things by hand: slides, a workbook backing up the numbers, and a short memo that directors read in advance. She wonders whether one request could cover them all.

Claude Cowork did so in Claude Academy's board-deck example, where it saved three files locally:

1. `q3-board-deck.pptx`, a PowerPoint presentation with narrative structure: 14 slides with speaker notes and anticipated board questions.
2. `q3-data-appendix.xlsx`, an Excel data appendix with six tabs, including revenue reconciliation, customer retention and NPS trends.
3. `q3-executive-brief.docx`, a two-page Word pre-read for executives.

The example prompt asked for the deck, the appendix and the brief by name. Samira does the same in her own request, working in Claude Desktop with local file access turned on.